**Inline cards and fullscreen view**

Inline cards and fullscreen view are the two ways that interactive connectors, which open live apps in a Claude conversation, can appear. Inline cards are compact components embedded in the conversation that show summaries, confirmations or quick actions. Fullscreen view provides an immersive interface for complex interactions such as data visualizations or document editing. The conversation composer remains available in fullscreen view, so the user can continue chatting with Claude.